**Q: Our Ruby service streams Claude's replies with `each_streaming`. Which actions in that block make me the owner of the conversation history?**

Two of them. In the Ruby SDK's tool runner (beta), you take over message history when, inside an `each_streaming` or `each_message` block, you assign a new value to `runner.params[:messages]` or call `feed_messages`. Taking over means that the runner doesn't append that turn's assistant message or tool results, so you have to add them yourself if you want the turn to count.

Location decides it. The same `feed_messages` call placed between `next_message` calls doesn't take over, and reassigning `runner.params[:messages]` takes over only when it happens within one of those two blocks. Change state conditionally inside the block so that the loop can still exit when Claude makes no tool calls.